**Q: I pair workflow phase starts and ends by order and key my dictionary on the phase name. Works in testing. Anything wrong with that?**

Both choices are fragile in Claude Managed Agents dynamic workflows (beta). Match each `workflow_run.phase_ended` to its start through the `phase_started_id` field instead of by position, since one-at-a-time ordering is current behavior that the API doesn't promise. Key phases on `id`, because names aren't guaranteed unique.

Also be careful about what you infer from these events. They say which phase is open and nothing about whether that phase's work finished, so a `workflow_run.phase_ended` shouldn't be shown as a success. How the run ended is reported by the run's end event, `workflow_run.status_ended`.